Checking that storage accepts a file the way a Claude connector upload delivers it takes one command, run from outside your network, that prints the HTTP status returned. For a 400 MiB file the timeout becomes 130, because above 200 MiB `--max-time` changes from 80 to 30 plus one second for each 4 MiB. This version also assumes a `PUT` target listing no `Content-Type`, so an empty header keeps curl from supplying its own:

```bash
curl --http1.1 --ipv4 --request PUT --data-binary @FILE \
  --header 'Content-Type:' --header 'Expect:' --max-time 130 \
  --output /dev/null --write-out '%{http_code}\n' 'URL'
```

`URL`, the method and the headers come from the upload target that the MCP server returned through the experimental `io.modelcontextprotocol/files` extension.